# How to connect a Google Cloud identity in Claude Tag

A Google Cloud identity connection lets Claude in Claude Tag call Google Cloud APIs by exchanging a short-lived identity token at a workload identity pool you create. You must be an organization Owner or an admin with full Claude Tag management permission. Set up the pool, provider, and IAM grants first.

1. Open the **Federated agent access** page under **Claude Tag** in the admin settings. In **Cloud roles**, click **Connect a Google Cloud identity**.
2. In **Workload identity provider**, type `//iam.googleapis.com/` and then the provider's full name as Google reports it:

   ```text
   //iam.googleapis.com/projects/123456789/locations/global/workloadIdentityPools/claude/providers/agents
   ```

   The name takes the project number from the project's dashboard in the Google Cloud console, not the project ID. What you type is stored unchanged and serves as the token's audience.
3. In **Service account to act as (optional)**, enter an email such as `claude@my-project.iam.gserviceaccount.com` if Claude should act as a service account. An empty field makes Claude act as the federated identity itself.
4. Review the credential-minting checkbox and fill in **Allowed Google hosts**.
5. Select **The provider's attribute condition requires the subject prefix shown above**, which enables **Connect identity**. Do this only if the condition pins `assertion.sub` to one or more full subjects under your **Subject prefix**, or at minimum pins `assertion.sub` to that prefix (or, if mapped, `attribute.org` to your organization ID).
6. Pick a bundle from **Access bundle**, or create one: click **New bundle** if shown, enter a **Bundle name**, and click **Create bundle**. Then click **Connect identity**.

The connection lives in that bundle, and Claude uses it in channels where the bundle applies, within the limits for channels with guests and Slack Connect channels. A bundle created in this dialog applies nowhere until you choose places for it.